**Advisor tool: recommended lifecycle**

The Claude API advisor tool (beta `advisor-tool-2026-03-01`), through which the request's model consults an advisor model, is best left unchanged for the length of a conversation. Its `caching` is set once. A different advisor, or none at all, is introduced only when a new conversation starts. The reason is that removing the tool, changing its `model` and changing its `caching` are all edits to `tools`, and they invalidate the thinking blocks already in the history. Where the history-editing check is enforced, that can mean a 400.